Samir supports customers of an accounting product and wants the team's agent to fetch pages only from the product's own manual site.

With the Anthropic Terraform provider, he sets `allowed_domains` on the `web_fetch` tool of the `anthropic_beta_agent` resource, a Managed Agents agent. This List of String restricts `web_fetch` to URLs whose host is a listed domain or a subdomain of one, so subdomains need no entries of their own.

```terraform
tools = [{
  agent_toolset_20260401 = {
    configs = [{ web_fetch = { allowed_domains = ["docs.example.com"] } }]
  }
}]
```

Each entry is a plain hostname like "docs.example.com", without scheme, port or path, so Samir cannot paste in a full URL. The list holds at most 64 entries. An empty list is rejected; the field should be omitted instead. `allowed_domains` also cannot be combined with `blocked_domains`, the list of hosts never to fetch.